**Where do variables in `allowedMcpServers` get their values?**

I've got a `${VAR}` reference inside a `serverUrl` entry on the Claude Code MCP allowlist, and it seems to be skipped altogether. Where does the value come from, and why would the entry do nothing?

As of Claude Code v2.1.219, allowlist entries draw on two sources: the environment Claude Code started with, and `env` values from managed settings. A variable set in a project or user settings file can't change what the entry means.

There is also a rule that may explain the skipped entry. When expanding a variable would change an allowlist URL entry's scheme, host, or path scope, Claude Code ignores that entry. Check whether your variable affects one of those parts. A literal pattern such as `https://mcp.example.com/*` avoids the problem and is the recommended form for enforcement.